**Setting up Claude Science in Cowork first (CMEK organizations)**

Cowork is where some organizations with customer-managed encryption keys (CMEK) have to set up Claude Science first. The requirement applies when the organization keeps the **Chat and Cowork unified** setting off, or when it has zero data retention for Claude Code. Either condition is enough. That setup comes before an Owner lets members run Claude Science code on their own computers or over SSH.